**At what point does a tool marked `defer_loading: true` get locked in? I'd like to fix a typo in its description on a live conversation.**

It depends on whether anything has referred to the tool yet. In the Claude API, a deferred tool stays out of Claude's context until a message or a tool search result refers to it. It also stays out of the prefix check, which verifies on models with preserved thinking that the content before a thinking block is unchanged.

Before that first reference, you can add, update, or remove the tool without it counting as a change. After it, the typo fix is a change and can invalidate thinking. Flipping `defer_loading` on or off also counts as changing `tools`.